**So I was happily steering Claude Code from my phone, and now my terminal says "Trusted devices now required — run /remote-control to start a new session". Did I break something? Is the session on my laptop gone?**

The session on your laptop is still there. It keeps running in Claude Code, only without Remote Control, the feature that connects your phone or browser to it.

The message describes a change in what applies to you. Your Remote Control session began without the Trusted Devices requirement, and that requirement now covers you. As the text of `Trusted devices now required — run /remote-control to start a new session` indicates, remote access comes back through a new Remote Control session, which you start with `/remote-control`.